Bond pricing, bond future pricing, bond reference, fixed income risk analytics and scenario calculation each have a named tool in one Claude marketplace listing. In that order, the identifiers are `bond_price`, `bond_future_price`, `fixed_income_bond_reference`, `fixed_income_risk_analytics` and `yieldbook_scenario_calculation`. The listing that names them is for the LSEG Connector, where LSEG is London Stock Exchange Group.